An ordinary call in the Anthropic C# SDK deserializes the Claude API's reply into a C# class. While debugging, you may want to look at the HTTP layer instead: which status came back, which headers were set, what the raw body contains. Any HTTP method call on a client or service exposes this once it is prefixed with `WithRawResponse`. The result offers `StatusCode` and `Headers`, and its `RawMessage` property holds the `HttpResponseMessage`.

```csharp
using System;
using Anthropic;
using Anthropic.Models.Messages;

AnthropicClient client = new();

MessageCreateParams request = new()
{
    MaxTokens = 1024,
    Messages = [new UserMessageParam { Content = "Ping" }],
    Model = Model.ClaudeOpus5_6,
};

var raw = await client.WithRawResponse.Messages.Create(request);
Console.WriteLine(raw.StatusCode);
```